Claude is best used for the heavy lifting when building a presentation in Claude.ai. It quickly outlines the important sections, saving time that might otherwise go to copying and pasting content. After that first pass, Claude remains the tool for iterating on larger structural changes, while the user tweaks colors and smaller details personally. Claude Academy recommends this division of labor in its "Turn research into presentations" use case.